**What is the compliance-tracking skill, and where does it live?**

It is one of the skills in the Operations plugin, which Anthropic publishes in the GitHub repository anthropics/knowledge-work-plugins. The file is `operations/skills/compliance-tracking/SKILL.md`. It gives Claude three jobs: helping track compliance requirements, preparing for audits and maintaining regulatory readiness. The plugin is designed primarily for Cowork, Anthropic's agentic desktop application, and it also works in Claude Code. These commands install it:

```bash
claude plugin marketplace add anthropics/knowledge-work-plugins
claude plugin install operations@knowledge-work-plugins
```